A two-person studio is piloting a recipe-costing tool for restaurants and hasn't published its app yet. A friendly chef agrees to try account linking, can't complete it, and clicks the button that takes him back to the tool. The studio's callback handler records `error=access_denied`.

This is how Claude Platform OAuth linked billing, a beta feature on the Claude API, treats an app that isn't live. A person who is missing from the app's **Test users** list can't link it, and `access_denied` arrives once they click the button that returns to the app. The description says `the user declined the request`, even though the chef declined nothing.

The studio has two fixes available: add the chef as a test user, or publish the app. After either one, it sends him to approve with a new pushed authorization request.